Dozens of community choirs share one rehearsal-planning app, and its only storage is a key-value database. The developer sees Claude asking for paths that begin with `/memories` and wonders whether the app now needs a real file system, with every choir's notes mixed in one folder.

It needs neither. In Claude's memory tool, `/memories` is a prefix that the developer's handler maps onto real storage. A per-user directory works, and so do keys in a database. The handler can turn a request for a file under `/memories` into a key that belongs to the choir currently signed in.

That mapping carries a security duty. Every memory operation must be confined to the `/memories` directory as protection against path traversal, where a requested path leads outside the intended directory. The handler must reject any path outside `/memories` instead of translating it.